**Q: In the Zoom Video SDK for Web, I believe the answer to a camera control request comes as a boolean, and the decline reason may be missing. Have I got that right?**

You have. The response to a camera control request is delivered by the `far-end-camera-response-control` event. Its payload includes `isApproved`, a boolean, alongside `userId` (number) and `displayName` (string). The `reason` field has the type `FarEndCameraControlDeclinedReason` and is marked optional, so your handler has to cope with payloads that leave it out. The full shape is this:

```typescript
client.on('far-end-camera-response-control', (payload: {
  userId: number;
  displayName: string;
  isApproved: boolean;
  reason?: FarEndCameraControlDeclinedReason;
}) => {});
```